**Q: So I registered an OIDC issuer through the Claude API and got two nested objects back, `poll_status` and `jwks`. What am I supposed to find inside them?**

In the example response for Create Federation Issuer (`POST /v1/organizations/federation_issuers`), they look like this:

```json
{
  "jwks": {
    "type": "discovery",
    "ca_cert_pem": "ca_cert_pem",
    "discovery_base": "discovery_base"
  },
  "poll_status": {
    "consecutive_failures": 0,
    "last_fetched_at": "2019-12-27T18:11:19.117Z",
    "next_poll_at": "2019-12-27T18:11:19.117Z"
  }
}
```

`poll_status` reports Anthropic's polling of the issuer's signing keys (JWKS): `consecutive_failures` counts failed fetches since the last success, `last_fetched_at` is when the last successful fetch completed, and `next_poll_at` is the next scheduled fetch, null if paused. The whole object is typically null for inline-key issuers, when status is temporarily unavailable, or before polling starts.

A discovery-mode `jwks` object holds `type: "discovery"`, the optional custom CA `ca_cert_pem`, and `discovery_base`, set when the discovery URL differs from `issuer_url`.